**If Claude queues 200 subtasks, do 200 subagents start at once?**

*That number in Anthropic's orchestration mode example scared me.*

No, at most 10 run together in the Python version. The example, which fans Claude API work out to parallel subagents, keeps two independent caps:

```python
MAX_CONCURRENT = 10
MAX_TOTAL_SUBTASKS = 2 if DOC_TEST_MODE else 200
```

`MAX_TOTAL_SUBTASKS` bounds how many subtasks the model may queue in a single call to the Workflow tool (the 2 applies only to an automated test mode). `MAX_CONCURRENT` bounds how many subagents are running at any moment. Because the limits are separate, the model can plan a large backlog without launching all of it at once. The PHP port is the exception: it runs sequentially and ignores `MAX_CONCURRENT`.